Whenever a click fails on a shelter's site, a pet-adoption finder crashes instead of carrying on. The developer's helper function attaches the current list of open tabs to every reply it sends Claude, successful or not, and the failed ones get the whole request refused.

In the browser use tool (`browser_toolset_20260801`), tab information travels in a `browser_state` block, and the Claude API rejects that block on any result marked `is_error: true`. A failed member call is answered with the error flag, text explaining the failure, and the echoed toolset name:

```json
{
  "type": "tool_result",
  "tool_use_id": "toolu_01D7FLrfh4GYq7yT1ULFeyMV",
  "toolset_name": "browser",
  "is_error": true,
  "content": "Error: ref_3 is stale or not found on the current page. Re-read the page to get fresh references."
}
```

No tab news is lost. A tab that opened during the failed call gets no `tab_opened` entry, but it shows up in the `tabs` inventory of the next successful result.